# Troubleshooting: `!fork` in Claude Tag produced no new thread

**Symptom.** You sent `@Claude !fork #channel <prompt>` to Claude Tag (Claude in Slack) to continue a thread's conversation in another channel, and no new thread appeared.

**What you should see.** When Claude can't set up a fork, it answers with a note that is visible only to you. Neither the original channel nor the destination receives a post, so your teammates see no failure message from Claude. Read that note, then check the destination against the requirements below.

**Was the channel sent as a mention?** Choose the destination from the list that Slack shows when you type `#`. Picking it from that autocomplete makes it arrive as a channel mention.

**Is the destination public?** A fork into another channel needs a public channel as its target.

**Are you a member?** The person who runs the command must belong to the destination channel.

**Is Claude a member?** Claude has to be in the destination too. If it hasn't been added, run this there first and then repeat the fork:

```text
/invite @Claude
```

**Is the destination in a different workspace?** On Slack Enterprise Grid, a fork can land in a public channel of another workspace in your grid, provided that workspace is paired to the same Claude organization. A channel that is shared across workspaces is not a valid destination.

**Is a Slack Connect channel involved?** In a channel shared with another company, only `!help`, `!mute`, `!unmute`, `!restart`, and `!fast` work, so `!fork` isn't available there.